# Prompt-editing workshop: wording that leads to computed answers

A finance tutoring app calls the Claude API with `model="claude-opus-5-6"`, `max_tokens=4096` and this entry in the `tools` list of `client.messages.create(...)` in the Python SDK:

```python
tools=[{"type": "code_execution_20250825", "name": "code_execution"}]
```

The entry switches on the code execution tool, a sandbox where Claude can run Bash commands and work with files. It makes execution available without making it mandatory: `claude-opus-5-6` weighs each request and decides whether running code would help. Four prompts from the app show how wording and task interact.

| Prompt | Kind of request | Expected handling |
|---|---|---|
| "What is 12 times 12?" | Simple arithmetic | Direct answer |
| "Explain compound interest to a teenager." | Factual, conversational | Direct answer |
| "Simulate 10,000 portfolio paths and chart the outcomes." | Simulation and visualization | Code runs |
| "Is my payoff figure for this loan right?" | Borderline | Either is possible |

The first two rows need no editing. Well-known math facts, simple unit conversions, translations and creative requests also get direct replies.

Row three is already natural territory for the tool, along with large-number or many-step math, precision-sensitive results, data analysis, file parsing and algorithm execution. Claude delivers its findings with the charts, calculations or analysis it produced.

Only row four deserves a rewrite. If the tutor wants the figure checked by execution, the prompt should say so: "Is my payoff figure for this loan right? Run code to verify this." An explicit request to "run," "compute," or "execute" leads Claude to run code. A basic example of the same technique names the tool outright: "Use the code execution tool to calculate the mean and standard deviation of [1, 2, 3, 4, 5, 6, 7, 8, 9, 10]".